After six rounds of tuning, a meeting-summary tool built on the Claude API needs a one-line result for the product manager. The developer has two figures. On the meetings she read while fixing failures, the score went from 60 to 88. On a separate test set, it went from 62 to 70. The larger jump is tempting.

The `/claude-api hillclimb` workflow, which improves a Claude-powered app in rounds against a fixed eval of scored cases, is firm about which figure counts. The number that matters at the end is the test-set delta versus the starting point, meaning the final test score minus the initial one. Improvement on the cases read while iterating is part of the process and is not the result.

She reports a gain of 8 points, from 62 to 70. The 28-point rise describes the cases that her changes were tuned on.